**Storing Managed Agents credential secrets in HashiCorp Vault**

A self-hosted Claude Managed Agents server that keeps credential secrets in HashiCorp Vault has to reach Vault, log in, and write under its own name prefix. It reaches Vault at `address`, such as `https://vault.internal:8200`, and writes under `prefix`, such as `cma-server/prod/`. For the login, choose one method and no more from `approle`, `kubernetes` and `token_file`. All of this goes in the settings file's `secret_store` section with the type `hashicorp_vault`. The example uses a token file:

```yaml
secret_store:
  type: hashicorp_vault
  address: https://vault.internal:8200
  prefix: cma-server/prod/
  token_file: /run/vault/token
```